Daniel tests software for an online shop. Before a release he needs to see which feature switches are on and what a certain group of customers will get, but he dislikes memorizing commands and asks whether plain sentences will do.

With the Confidence plugin for Claude Code, they will. Users can ask Claude to work with their Spotify Confidence feature flags in natural language. Example requests include:

- "create a feature flag for the new checkout flow"
- "list all active flags"
- "resolve flag values for user segment X"

The second and third fit Daniel's pre-release check, with X standing for the group of users he cares about. These requests correspond to the plugin's tools for creating, listing and resolving flags, which it offers through MCP servers connected to the Confidence platform. Migrations and new account setup use slash commands.